**Job hours in the `custom-connector` skill**

The `custom-connector` skill in Anthropic's Claude for Manufacturing plugin places a check in front of labour hours. Before they are offered to the `quote-build` skill as actuals, Claude must establish whether they are measured (clock-in, MES) or are posted standards backflushed on completion, and which system is the source of record. Until that is confirmed, the hours are mapped with `actuals_confidence` low and with `confidence_reason` set to "hours basis unconfirmed: measured or backflushed not known". Discovery and mapping continue in the meantime, with the confirmation named as the prerequisite.